**A reviewer might take overnight to approve a call. Does the runtime meter tick the whole time?**

That depends on the session's status. In Claude Managed Agents with async tools, runtime accrues whenever the session is `running`. That includes stretches when the agent does nothing but wait for a script or for a call that the server runs.

A call that waits on you, such as your reviewer's approval, accrues no runtime once nothing else runs and the session is idle. Both conditions matter. Async tools let other work go on during an approval, so the session can remain `running` while the call waits, and that time counts. Watch for `session.status_idle` instead of assuming that a pending approval stops the meter.